`InterruptHookInput` is what an `Interrupt` hook callback receives in the TypeScript Agent SDK, and it requires Agent SDK v0.3.335 or later. It reports where the interrupt came from in `source` and why it happened in `reason`. The `source` is `"user"`, `"session"` or `"system"`, and the `reason` is `"stop"`, `"permission_denied"`, `"rewind"` or `"other"`. An optional `via` field is `"terminal"` or `"client"`.

```typescript
type InterruptHookInput = BaseHookInput & {
  hook_event_name: "Interrupt";
  source: "user" | "session" | "system";
  reason: "stop" | "permission_denied" | "rewind" | "other";
  via?: "terminal" | "client";
};
```